**Q: Apart from security and authorization, which MCP groups does the Financial Services Interest Group connect with, and over what?**

Three more groups in the Model Context Protocol (MCP) community are related to the Financial Services Interest Group (FSIG). The Tool Annotations IG (Interest Group) receives requirements from FSIG, because trust and sensitivity annotations bear directly on how financial tools are exposed. The Interceptors WG (Working Group) is where FSIG takes use cases that involve observing tool calls. With the Registry WG the link is an overlap of concerns: server provenance and publishing metadata intersect with the supply-chain and admission questions that matter in finance.